Audit logs for a Claude organization record a defined list of events, which is given in the article "Access audit logs". Activity in Claude Cowork, the product where users hand multi-step tasks to Claude and return to finished deliverables, is not on that list. An enterprise admin who searches the audit logs will therefore not find Cowork activity recorded there. Transcripts of Cowork sessions come from the Compliance API.